**Q: Can I narrow connector usage to, say, Claude Code or Cowork activity for one group? How do multiple filters combine?**

Yes, with `filter[]` on the Claude API's beta Get Connector Usage endpoint (Claude Enterprise plan, `read:analytics` key). Each entry has the form `dimension:value`. Repeating a dimension means OR, and different dimensions combine with AND:

```
GET /v1/organizations/analytics/connectors?date=2026-03-10&filter[]=product:claude_code&filter[]=product:cowork&filter[]=rbac_group_id:{id}
```

That request means Claude Code or Cowork, and the RBAC group whose id replaces `{id}`. Four dimensions are supported on this endpoint: `connector_name`, `product`, `rbac_group_id` and `user_id`. Any other dimension returns 400. A request can hold at most 100 `filter[]` entries.